A team whose code review lives at a URL other than github.com can redirect the pull request badge in Claude Code's footer to that URL. The setting for this, introduced in version 2.1.119, is `prUrlTemplate`. That same release offered a way to keep the working directory out of the logo displayed at startup, through an environment variable named `CLAUDE_CODE_HIDE_CWD`.